**Troubleshooting: an MCP client implements URL elicitation but advertises only forms**

*Applies to:* Model Context Protocol (MCP) clients following SEP-1036 (created 2025-07-22). That proposal has Final status and records the accepted design only; the current MCP specification and its changelog are authoritative.

**Symptom.** The client has code for URL mode elicitation, the out-of-band mode in which a server asks the user to open an external URL for a sensitive interaction. Even so, its declared capabilities say that it supports only form mode, the in-band mode for structured data.

**Cause.** During initialization the client sends an empty object:

```json
{
  "capabilities": {
    "elicitation": {}
  }
}
```

An empty `elicitation` object does not mean "every mode". SEP-1036 treats it, for backwards compatibility, as equivalent to declaring `form` alone.

**Fix.** List each supported mode by name. A client that handles both sends:

```json
{
  "capabilities": {
    "elicitation": {
      "form": {},
      "url": {}
    }
  }
}
```

Two rules apply to this declaration. A client that supports elicitation MUST declare the `elicitation` capability during initialization, and a client that declares it MUST support at least one mode, `form` or `url`.

**What the fix does not require.** Declaring `url` does not call for changes to the client's token handling. The bearer token that the MCP client holds stays the same through a URL elicitation. The client has a single responsibility in that mode, which is to give the user context about the URL that the server wants opened.